**Setting up an MCP tunnel in Claude Enterprise on Kubernetes**

MCP tunnel setup in Claude Enterprise on Kubernetes is shared between two roles. An engineer deploys the tunnel stack, the software that runs the tunnel client and the proxy, using Helm, Argo CD, `kubectl apply`, or Kustomize, and runs the commands in bash or zsh. An Owner, which here means someone with the Owner or Primary Owner role, performs the steps that happen in claude.ai. These deployment tools apply to Kubernetes. On a Linux host, the tunnel is set up with Docker Compose instead.